**`sandbox_egress_restricted`**

`sandbox_egress_restricted` is an error code that Validate Plugin Marketplace Repository (`POST /v1/organizations/plugin_marketplaces/validate_repository`) can return. It comes with HTTP status 403 and is found as the value of `error.details.error_code` in the response body. The endpoint, part of the Plugins API for Claude Enterprise organizations, can also return the general HTTP errors that any method can.